**Handling resolution changes in an SDL2 renderer for Zoom video**

When the width or height of a Zoom Video SDK stream differs from the stored values, the SDL2 example in the Zoom plugin's Linux guide `raw-data-vs-canvas.md` destroys its current texture with `SDL_DestroyTexture` and makes a new one at the new size. The same check covers the case where there is no texture yet. Either way, the texture is a streaming YUV texture, produced by passing `SDL_PIXELFORMAT_IYUV` and `SDL_TEXTUREACCESS_STREAMING` to `SDL_CreateTexture`.

```cpp
texture_ = SDL_CreateTexture(renderer_, SDL_PIXELFORMAT_IYUV,
                            SDL_TEXTUREACCESS_STREAMING, width, height);
```